**Authorization server metadata discovery in MCP**

Authorization server metadata describes an authorization server's endpoints and supported capabilities. Under the Model Context Protocol (MCP) specification 2026-07-28, an MCP client fetches it with GET requests to the authorization server, trying OAuth 2.0 Authorization Server Metadata and OpenID Connect discovery endpoints in priority order. For an issuer with no path, such as `https://auth.example.com`, the order is:

1. `https://auth.example.com/.well-known/oauth-authorization-server`
2. `https://auth.example.com/.well-known/openid-configuration`

The authorization server returns its metadata. The client must reject a document whose `issuer` differs from the issuer used to build the URL.